For searching and exploring data from the lifecycle of regulated software, the Claude marketplace on claude.com carries an entry named Ketryx. The marketplace sums it up in the words "Search and explore regulated software lifecycle data." A user who wants it available in Claude can add it from that page, where an "Add to Claude" link appears beneath the description.